A Seine boat-tour operator's assistant asks Claude about Paris weather with thinking on. The reply holds a tool call and a reasoning block whose text is blank, and the developer wonders what the next Claude API request should contain.

The `messages` array needs three entries: the question, the assistant's `content` as received, and a `user` message with the result. The blank `thinking` block still goes back with its `signature`, and `tool_use_id` repeats the call's `id`.

```json
{
  "messages": [
    { "role": "user", "content": "What's the weather in Paris?" },
    {
      "role": "assistant",
      "content": [
        {
          "type": "thinking",
          "thinking": "",
          "signature": "EqMBCkYICxIM..."
        },
        {
          "type": "tool_use",
          "id": "toolu_01CswdEQBMshySk6Y9DFKrfq",
          "name": "get_weather",
          "input": { "location": "Paris" }
        }
      ]
    },
    {
      "role": "user",
      "content": [
        {
          "type": "tool_result",
          "tool_use_id": "toolu_01CswdEQBMshySk6Y9DFKrfq",
          "content": "20°C, sunny"
        }
      ]
    }
  ]
}
```

Sent this way, the message lets Claude continue from the reasoning that led to the `get_weather` call.